**Visuals for lab meetings and conference talks via BioRender in Claude**

*I have to walk my lab through our protocol next week, then turn it into a conference poster. Is the BioRender connector in Claude any use for that?*

It suits both jobs. Describe your experimental workflow or its steps to Claude with the BioRender connector connected, and you get icon and template recommendations for internal lab meetings and for conference presentations and posters. For a protein crystallization talk, the request might be:

"I need to explain the experimental workflow for protein crystallization during a presentation. Can you find templates showing the process, including protein expression and purification, protein crystallization, and X-ray diffraction?"

Replace those stages with the steps of your own protocol. The connector requires logging in with an active BioRender account.